Ben coordinates volunteers for a charity gala and ends nearly every question to his AI assistant with the same line asking for links to the event spreadsheet. He keeps that sentence in a sticky note so he can paste it, and his teammates forget to include it.

Claude Tag makes the sticky note unnecessary. Available for Team and Enterprise accounts, it adds Claude to a channel in a team workspace like Slack. As Claude follows along in the channel, it can remember important details and save any instructions it is given. Ben tells it once:

"Remember for this channel: include links directly to the source information in the event spreadsheet when answering questions."

Claude saves that instruction, so the team does not have to explain the same thing over and over again.